An engineering director opens a folder of old design write-ups and can't tell which ones still apply, when they were written, or whose approval they needed. She wants every future record to answer those questions at the top.

The `/architecture` skill in Anthropic's Engineering plugin writes Architecture Decision Records (ADRs) from a template whose opening lines cover this:

```markdown
# ADR-[number]: [Title]

**Status:** Proposed | Accepted | Deprecated | Superseded
**Date:** [Date]
**Deciders:** [Who needs to sign off]
```

A numbered title comes first. Status takes one of four values: Proposed, Accepted, Deprecated or Superseded. Date follows, and Deciders lists the people who need to sign off. A reader scanning the folder sees each record's standing, age and approvers before reading anything else.